Claude Sonnet 5 is the model behind the test runs and screenshots of one example plugin in anthropics/claude-code-playground, and Claude working in Claude Code built that plugin. Models were involved in making and testing it, yet the plugin's own code makes no call to a model. The plugin in question is Replay Theater, a Claude Code mod that shows the file edits of the last turn as a series of diffs.